**`~/Library/Logs/Claude-3p` on macOS**

`~/Library/Logs/Claude-3p` is the macOS folder that holds the logs of a third-party (3P) deployment of Claude Desktop. In v2.110.0, released on 2026-09-15, the Cowork workspace's log files and other native log files were changed to be written there with the rest of the deployment's logs. Those files had previously gone to `~/Library/Logs/Claude`.